**Forty pages of manual for one error code**

An appliance maker's support agent on Claude Opus 5.6 looks up dishwasher faults with a document tool. Logs show it printing whole chapters to explain a single blinking light.

On some tasks with search or document tools, Claude Opus 5.6 can read more than the task needs. Because this isn't coding work, the developer can put this text at the start of the system prompt:

```text
Keep each tool output small. Use narrow search terms and print only the few lines or the one section you need. Widen only if the first look misses. The reader sees only your final answer, not your research, so anything you found and left out is lost to them.
```

In Anthropic's testing, the text slightly lowered scores on web research and workflow evaluations, so the developer checks answer quality on real support questions. The text isn't recommended for coding.